**Environment worker: network and host needs**

Environment workers for Claude Managed Agents self-hosted environments (beta) are processes on your infrastructure that poll the environment's work queue for sessions. Their network requirement is limited to outbound HTTPS. For the prebuilt worker in the `ant` CLI, the host has two further conditions: it runs Linux or macOS, and Bash is present at `/bin/bash`. That path is exact, so a Bash binary found only in some other directory does not meet the requirement.